**Q: What stops the Code Modernization plugin from passing only on easy test cases, or on tests too weak to ever go red?**

The plugin's proof command in Claude Code, `modernize-verify`, checks both risks. For easy cases, it invents at least ten new inputs and compares old and new code again. These cover boundaries, empty input, huge input and unusual order, plus malformed records when you asked for exact behavior with quirks included. A suite that passes only on the cases the model chose gets caught this way.

For weak tests, it uses a canary: a deliberate one-line break that must turn tests red. The comparison itself is also checked, by changing one byte of an output.